**I'm building a general-purpose helper on Managed Agents and was going to turn on web search and fetch just in case. Good idea? And how do I toggle single tools anyway?**

Leave them off for that agent. In Claude Managed Agents (beta `managed-agents-2026-04-01`), `web_fetch` and `web_search` are best enabled only when the job as described needs the web. A general-purpose or open-ended job doesn't qualify.

Individual tools in the `agent_toolset_20260401` toolset are switched through its `configs` array, where each entry has a `name` and an `enabled` flag. This JSON goes in `tools` on `POST /v1/agents`:

```json
{
  "type": "agent_toolset_20260401",
  "default_config": { "permission_policy": { "type": "auto" } },
  "configs": [
    { "name": "web_fetch", "enabled": false },
    { "name": "web_search", "enabled": false }
  ]
}
```

For an agent whose task does call for the web, set `"enabled": true` on the relevant entry.